**My manager asked me to prepare our CMEK rollout, and I've never done this. Can I treat Anthropic's list of turned-off features as the complete set of things that will change?**

No. For Claude Platform, the list of features that customer-managed encryption keys (CMEK) turn off or change is not exhaustive. It names items such as Playground History and Share, but it doesn't claim to name everything. Review it with your team before you set up CMEK.

Give extra attention to beta and research preview features. Some are listed as covered, such as Claude Managed Agents (beta) and dreams (research preview). A beta or research preview feature that the Claude Platform coverage list doesn't name might not be covered by CMEK.